A team tracking how much traffic still goes to models that predate Claude Opus 4.6 and Claude Sonnet 4.6 can use a side effect of data residency reporting. Models released before February 2026 can't take the `inference_geo` request parameter, and their usage is therefore recorded as `"not_available"` for that dimension. In a Claude Console organization, a request to `/v1/organizations/usage_report/messages` (the legacy Usage and Cost API on Claude Platform) targets those models with this filter:

```text
inference_geos[]=not_available
```